**Q: I need every Claude Opus version's input and output price for a comparison slide. Quick rundown?**

They fall into three groups. All figures are USD per million tokens (MTok):

| Models | Base input | Output |
| :-- | :-- | :-- |
| Claude Opus 5.6, Opus 5.5 | $4 | $20 |
| Claude Opus 5, 4.8, 4.7, 4.6, 4.5 | $5 | $25 |
| Claude Opus 4.1, Opus 4 | $15 | $75 |

Flag the last row on your slide, because both of those models are retired except on some cloud platforms. Claude Opus 4.1 remains on Claude Models on Google Cloud (Google managed) and Bedrock, and Claude Opus 4 remains on Claude Models on Google Cloud (Google managed). Prompt cache writes and reads have separate rates that this table leaves out.